**I've been looking at Ory Corp's Lumen plugin for Claude and I'm curious about the plumbing. How does it get from my source files to something Claude can actually search?**

Lumen does it in three steps. First, it indexes the codebase with Go AST parsing; an AST, or abstract syntax tree, represents code as a structure instead of raw text. Second, it creates embeddings, numeric vectors that capture meaning, using either Ollama or LM Studio. Third, it exposes vector search over those embeddings to Claude through an MCP (Model Context Protocol) server. Claude therefore queries the MCP server, while Go AST parsing builds the index and Ollama or LM Studio supplies the embeddings.